# Tutorial: extracting a threaded discussion as JSON

Forum replies nest inside one another, which tempts a developer to define a comment that contains comments. Structured outputs on the Claude API, which make Claude's JSON conform to a schema, do not support recursive schemas. Recursion through `$defs` or `definitions` returns a 400 error. A reference to the root, `"$ref": "#"`, placed outside `$defs` and `definitions` is accepted, but that acceptance does not make recursion supported.

**Step 1: flatten.** Ask for one array in which every comment names its parent.

**Step 2: define the item once.** Non-recursive reuse through `$ref`, `$defs` and `definitions` works. Keep the definition inside the schema, because an external reference such as `'$ref': 'http://...'` is rejected with a 400.

**Step 3: close every object.** `additionalProperties` has to be `false`, and any other value is a 400 error. `required` is supported, as is `default` on all supported types: object, array, string, integer, number, boolean and null.

**Step 4: require at least one comment.** `minItems` may be 0 or 1. Larger values and all other array constraints are refused with a 400.

```json
{
  "type": "object",
  "properties": {
    "comments": {
      "type": "array",
      "minItems": 1,
      "items": { "$ref": "#/$defs/comment" }
    }
  },
  "required": ["comments"],
  "additionalProperties": false,
  "$defs": {
    "comment": {
      "type": "object",
      "properties": {
        "id": { "type": "integer" },
        "reply_to": { "type": ["integer", "null"] },
        "body": { "type": "string" }
      },
      "required": ["id", "reply_to", "body"],
      "additionalProperties": false
    }
  }
}
```

**Step 5: rebuild.** Group the comments by `reply_to` in application code, treating `null` as a top-level post.

Claude 5.5 and earlier models differ in some rules and limits.